**Q: Where can I see what Claude has written down about me in Claude Desktop? We use the 3P version at work.**

In Claude Desktop on third-party (3P), where sessions run on the device and your organization's configuration turns on the Claude tab, go to **Settings > Your Claude** and click **Open** next to **Claude's memory**. The page lists each memory note with a summary and the time of its last update. Notes that belong to a project appear under that project's name. You can read, edit, and delete each note there.

Older versions have an extra requirement: before Claude Desktop 20.3155.0, your device must also be able to run Claude's virtual machine.